Why would a delete stop and leave the resource in Terraform state on Claude Managed Agents on Amazon Bedrock? One cause is an Amazon Bedrock project that isn't there. The Anthropic Terraform provider never confirms that the configured project exists, so the mistake surfaces when a resource is read or deleted, as the message `Cannot tell whether the resource exists`. The setting to compare against your real projects is `workspace_id` in the `platform = "bedrock"` provider block. Review `aws_region` too, then repeat the command.